**Comparison: the three deprecated skills in the Arcjet plugin**

The Arcjet plugin, a security plugin listed in the Claude marketplace, includes three skills that are marked as deprecated: add-ai-protection, add-guard-protection and add-request-protection. All three descriptions open with the same notice: "Deprecated: use the `arcjet` skill instead." The skills differ in the code they target and in the protections they name.

| Deprecated skill | Code it protects | Protection it adds |
|---|---|---|
| add-ai-protection | AI/LLM endpoints and non-HTTP code paths | Prompt injection detection, PII blocking, token budget rate limiting |
| add-guard-protection | AI agent tool calls, background jobs, queue workers and other non-HTTP code paths | Arcjet Guard protection |
| add-request-protection | A server-side route or endpoint | Rate limiting, bot detection, email validation, abuse prevention |

LLM stands for large language model, and PII stands for personally identifiable information.

Two of the three overlap in scope. Both add-ai-protection and add-guard-protection reach non-HTTP code paths, though only add-guard-protection names tool calls, jobs and queue workers one by one. Rate limiting also appears twice, in different forms: add-ai-protection offers token budget rate limiting, while add-request-protection offers rate limiting for a server-side route or endpoint. Bot detection, email validation and abuse prevention are named only for add-request-protection.

These differences do not change the replacement. Whichever of the three a developer would have chosen, the listing directs that developer to the `arcjet` skill.